**I want to add my own skill to a Claude Agent SDK project. What does the file look like?**

A skill is a `SKILL.md` file in its own directory, and it has two parts. YAML frontmatter sits between `---` lines at the top, and Markdown instructions follow it. For a security scan, you could create `.claude/skills/security-check/SKILL.md` with this content:

```markdown
---
name: security-check
description: Run a security vulnerability scan
---

Analyze the codebase for security vulnerabilities including:
- SQL injection risks
- XSS vulnerabilities
- Exposed credentials
- Insecure configurations
```

The `description` field decides when Claude invokes the skill, and the Markdown body holds the instructions, here a list of vulnerability types to look for. You write skills as files on disk because the Agent SDK has no programmatic API for registering them.